An engineering manager responsible for a dozen internal tool servers has to estimate next quarter's maintenance work. She has heard that per-connection tracking is leaving the protocol and fears that every server needs a rewrite.

SEP-2567 (created 2026-03-11, status Final), which removes sessions from the Model Context Protocol (MCP), acknowledges that this is a breaking change for anyone relying on them. It also cites an automated survey of a random sample of 1000 open source MCP server repos, classified by per-repo LLM analysis. In that sample, 90.0% had no application-level reference to the MCP session ID and needed no migration. The figure describes open source repos, so her first step is to check each of her own servers for uses of the session ID. HTTP servers that key state on `Mcp-Session-Id` must migrate to explicit handles, which are IDs returned by tools.